Priya maintains a small web app and keeps a browser chat window on her second monitor. Every question about her code means turning her head, copying a function over, and losing her place in the file she was reading.

The Claude Code extension for VS Code removes that back-and-forth. It adds a chat panel to VS Code itself, positioned next to the files she is working on, so the conversation with Claude and the code share one window. After installing the extension (it needs VS Code 1.94.0 or later, plus a Claude plan that includes Claude Code or a Claude Console account), she opens any file and clicks the Claude icon, an orange starburst at the top right of the editor. Once signed in, she types her questions into the prompt box at the bottom of that panel.